Gigabytes of drone photos sit on a roofing-inspection startup's workstation, next to stitching software that is already installed and tuned. The founder wants an agent to operate that software where it is, and has no wish to run the agent service himself.

Self-hosted sandboxes in Claude Managed Agents (beta) match that split. They move tool execution out of Anthropic-managed cloud sandboxes, so commands, files and network egress stay in infrastructure the startup controls. Anthropic keeps running the agent, and it still receives the inputs and outputs of every tool call. The founder creates a `self_hosted` environment and runs an environment worker, a process that claims queued sessions, on the workstation.

A different option covers a larger goal. If the startup later wanted the whole Managed Agents service on its own infrastructure, beyond the sandboxes, it would use self-hosted Claude Managed Agents.